Fast mode, which raises output tokens per second for supported Claude models, is supported on four platforms: the Claude API, Claude Models on Google Cloud (Anthropic managed), Claude Models on Google Cloud (Google managed), and Microsoft Foundry. Platform support is only part of the picture, since the feature's status depends on the model. In addition, certain models need the `fast-mode-2026-02-01` beta header in Messages API requests.